**Stop reasons other than `tool_use` with eagerly streamed input**

When tools use `eager_input_streaming` (unbuffered tool input on streamed Claude API requests), a `stop_reason` other than `tool_use` means the tool input may be incomplete, so no tool is run. Each value has its own response:

| `stop_reason` | Action |
| --- | --- |
| `max_tokens` | Retry with a higher `max_tokens` |
| `model_context_window_exceeded` | Shorten the conversation |
| `refusal` | Stop |
| `schema_enforcement_failed` | Stop |
| `pause_turn` | Continue the turn without running any tools |